Kofi is building a booking site for career coaches. A button on the main page should tell the framed Zoom page to join, and the frame should report back once it has.

In the "Web SDK Embedding" guide of the Zoom plugin, a partner-built Claude plugin in Anthropic's knowledge-work-plugins repository, the two pages talk through `postMessage`. The parent sends a typed message with an explicit target origin:

```javascript
const iframe = document.getElementById('zoom-frame');
iframe.contentWindow.postMessage({ 
  type: 'JOIN_MEETING',
  meetingNumber: '123456789',
  password: 'pass'
}, 'https://your-app.com');
```

The meeting page inside the iframe answers through `window.parent`:

```javascript
window.parent.postMessage({
  type: 'MEETING_STATUS',
  status: 'joined'
}, '*');
```

Each message carries a `type` field. In these examples, the parent's `JOIN_MEETING` message holds a meeting number and password and names `https://your-app.com` as its target origin, while the iframe's `MEETING_STATUS` message uses `'*'`.